**Q: So in the Glean plugin for Claude, enterprise-searcher finds material and doc-reader digs into documents. Have I got the split right?**

You have. The `enterprise-searcher` agent searches enterprise knowledge for relevant information on a topic, looking across documents, Slack, email and other sources. The `doc-reader` agent reads and analyzes enterprise documents, and what it extracts is key information, requirements or structured summaries. Locating what your company has said about a topic matches `enterprise-searcher`, and pulling the requirements out of a document matches `doc-reader`. Both are among the six agents in the Glean plugin for Claude.